**Can something review the auto mode rules I wrote?**

*I've written a dozen plain-English rules for Claude Code's auto mode, and honestly some might overlap or be too vague. I'm worried they'll block harmless work. Can I get a second opinion?*

Yes, Claude Code has a subcommand for that:

```bash
claude auto-mode critique
```

It gives AI feedback on your custom `allow`, `soft_deny`, `hard_deny`, and `environment` entries, the four lists that configure the classifier that reviews tool calls in auto mode. If you've written custom rules, it reviews them and flags three kinds of trouble: entries that are ambiguous, entries that are redundant, and entries likely to cause false positives. Those match your worries about vague wording, overlap, and harmless actions being blocked.